**Decision guide: three choices when adapting the Claude Tag gateway sample**

Anyone adapting the Claude Tag Custom Gateway sample (anthropics/claude-tag-wif-gateway-sample), which validates Claude Tag tokens and proxies requests to downstream services, faces several choices that carry risk.

**Should ":" be allowed in proxied paths?** The sample's traversal check decodes path segments, looks for traversal even in multiply encoded forms, and re-encodes the segments to a single unambiguous encoding before it builds the upstream URL. Being deliberately conservative, it also refuses any character that some class of upstream server is known to rewrite back into a traversal sequence. The colon is among them, because Windows/IIS-style servers strip it along with the rest of an NTFS alternate data stream suffix. If a proxied service legitimately needs colons, as in `resource:action` method names, remove `":"` from the rejection list in `sanitize_downstream_path` in `gateway/main.py`. You then accept the traversal risk on any upstream that strips a colon suffix, so make the change only when no such server can sit behind the gateway.

**Channel mapping or subject pins?** Prefer subject pins. The optional mapping based on a channel does not check the agent's organization, a limitation the sample deliberately accepts. What keeps other organizations out is the subject check on your own organization in the token's `sub` claim, through an exact pin or an `organization_principals` entry, and a channel mapping bypasses it. The audience check does not fill the gap, since tokens minted for another organization can carry your gateway's audience.

**How long should fetched signing keys be trusted?** `MAX_KEY_AGE_SECONDS` in `gateway/constants.py` sets this key age limit. Shorten it to reduce how long a withdrawn key stays accepted while the issuer cannot be reached. Lengthen it to keep the gateway answering through a longer outage.